For a team building a virtual classroom on Android, technical writer Hassan keeps an internal wiki. He plans to fill it from automatically collected copies of Zoom's developer pages, and he wonders whether such copies are complete enough for engineers to rely on alone.

A caution on exactly this appears in the Android Video SDK versioning reference of the Zoom plugin for Claude, a partner-built plugin in the anthropics/knowledge-work-plugins GitHub repository. It says: "Crawl of docs subpages may miss dynamic pages; confirm against official docs at build time."

A crawl is an automated pass that collects pages, and the reference warns that dynamic pages may be missing from the result. It does not claim that they always are. The remedy it gives has a set moment, which is build time. Hassan notes on the wiki that engineers should confirm Zoom Video SDK details against the official docs when they build.